**Anthropic C# SDK 12.16.0**

Version 12.16.0 of the Anthropic C# SDK, released on 2026-04-16, contained four additions. The SDK gained a tool runner, which was labeled beta in that release. On the API side, the version added the model `claude-opus-4-7`, token budgets, and `user_profiles`. The previous version, 12.15.0 from 2026-04-14, came before these features.